Third-party reports and issuer materials count as untrusted documents in Anthropic's sector-research agent, and the agent is split into three isolated tiers for that reason. `sector-reader` forms one tier, `comps-spreader` and the orchestrator share another, and `note-writer` makes up the last. This three-tier design belongs to the `market-researcher` managed-agent template in the GitHub repository anthropics/financial-services.